**`thread.params` for a move to the fallback model**

`thread.params` (C#, Go: `thread.Params`; Java: `thread.params()`; PHP: `$thread->params()`) gives the fields and conversation needed to start a new thread from the SDK thread helper for message threads (beta). One use involves server-side fallback on the Claude API. The helper never moves a conversation onto the fallback model by itself. To make that move, start a new thread from the params, set `model` to the fallback model, leave `fallbacks` out, and use parameters that this model accepts.